**Q: Claude can do so much through a bash tool. What would I gain by defining separate tools for particular actions?**

You gain control in the harness, the software that handles the tool calls Claude emits. Anthropic's April 2, 2026 article on agent harness design points out that Claude doesn't necessarily know an application's security boundary or UX surface. A bash tool gives Claude broad programmatic leverage, but all the harness receives is a command string, which has the same shape for every action. Promoting an action to a dedicated tool, also called a declarative tool, gives the harness an action-specific hook with typed arguments. The harness can then intercept, gate, render or audit that action.